**Page-supplied data goes beyond body text**

Visible text isn't the only thing a website supplies during a browsing session. The title and URL of a tab count too, and so do three fields describing a download: `url`, `path` and `error`. None of it deserves trust, since any page on the open web can carry text meant to manipulate Claude. When using the browser use tool on the Claude API, the application passes these values to Claude inside a `browser_state` block, and they should get the same caution as other page content.